Dropping from high to medium effort on one Claude model tier cut cost by 46% in a measured frontier-hard migration, when averaged over new eval runs. An earlier lone run, the cheapest of those used to choose the configuration, had made the cut look like 50%. The four-point difference is why an eval-driven cost search states its result as a fresh-run mean and not as the best selection pass. Another app's eval can give different figures, so the 46% indicates the shape of a result, not a guarantee.